An MCP client that operates under an enterprise identity provider (IdP) can opt in, when it needs to, to an alternative authorization profile in the Model Context Protocol. This alternative was designed as an addition to the existing OAuth profile. Its design was accepted as SEP-990, which was created on 2025-06-04 and is now kept as a historical record. Later protocol changes are tracked in the current MCP specification and its changelog instead.